**One plugin for standups, reviews, incidents and docs**

A software team that wants Claude's help with standups, code review, architecture decisions, incident response or technical documentation can cover all five areas with a single add-on. Connecting the team's existing tools is possible but not required, since standalone use is supported too. The add-on is the Engineering plugin, which Claude Cowork users can add when they set up work such as writing a design doc.